**Stopping an archived tunnel managed by Argo CD or `kubectl apply`**

To halt a compromised Claude Enterprise MCP tunnel stack after archiving, an Argo CD user first disables automated sync. Argo CD and `kubectl apply` installs then need three commands, which cut open calls and must not run before the archive:

```bash
kubectl delete deployment,replicaset -n mcp-tunnel -l app.kubernetes.io/instance=mcp-tunnel --cascade=orphan
kubectl delete pod -n mcp-tunnel --grace-period=1 \
  -l app.kubernetes.io/instance=mcp-tunnel,app.kubernetes.io/component=gateway
kubectl -n mcp-tunnel get pods
```

A Helm install adds one more between the pod deletion and the final listing: `helm uninstall mcp-tunnel -n mcp-tunnel`. The commands assume the install name `mcp-tunnel`.